Message threads is Anthropic's answer, in the Messages API, to a delay that grows with long agent sessions. Without the feature, a coding agent might make hundreds of requests in one session, and each request resends every earlier message and tool result. When the conversation reaches hundreds of thousands of tokens, resending all of it adds time before Claude starts responding. Message threads reduces that time to first token (TTFT) by having agents send only what is new since the last turn.